HTTP 529 is what an `overloaded_error` would normally correspond to on a non-streaming Claude Messages API request. In a stream, the API might occasionally send the failure as an `error` event instead, for example during high usage:

```sse
event: error
data: {"type": "error", "error": {"type": "overloaded_error", "message": "Overloaded"}}
```

Code built on an Anthropic SDK doesn't receive this event. The SDK ends the stream, and the code reading it gets an error.